**Q: Going through our gateway logs, I see the same `jti` on request after request from Claude Tag. Is somebody replaying a token? I also assumed that returning 403 would force a new one.**

A repeated `jti`, the token ID, is normal in Claude Tag federated agent access. Claude reuses a token for a session's requests to the same gateway for about five minutes, so requests a few minutes apart can carry the same ID. The reuse ends early if your gateway answers 401 to that token. Your assumption about 403 doesn't hold: a plain 403 from the gateway doesn't refresh the token.